Priya, a marketing analyst, has heard from a friend on a personal subscription that chatting with Claude and handing it tasks now happen in one place. At work she still sees chat and Claude Cowork as two separate options, and she asks the owner of her company's Claude organization whether something is broken.

Nothing is broken. The new Claude experience, which merges chat and Cowork, is rolling out to the Pro, Max, and Ultra plans. Team and Enterprise plans work differently: the combined experience is available only where **Chat and Cowork unified** is turned on. Priya's company is on Team and has left it off, so the two stay separate. If the company wants the merged experience, it needs that setting turned on. OpenTelemetry monitoring of Cowork, which streams session events to an organization's own tools, still applies to organizations that keep them separate.